**Reading a template before filling it: Step 1 of the 3-statement-model skill**

The 3-statement-model skill belongs to the model-builder plugin in Anthropic's anthropics/financial-services GitHub repository. It guides Claude in completing Excel templates that link an Income Statement (IS), a Balance Sheet (BS) and a Cash Flow Statement (CF). Step 1 is to analyze the template's structure before any data is entered. Step 2 covers filling in data without breaking formulas, Step 3 covers validating formulas, and Step 4 covers quality checks sheet by sheet.

The first task in Step 1 is to tell input cells, where data is typed, from formula cells, which calculate. Templates signal the difference through font color or cell shading. The skill gives the common convention as blue font for inputs, black font for formulas and green font for links to other sheets.

Two Excel tools help with this reading. Trace Precedents/Dependents (Formulas → Trace Precedents) shows how cells relate to one another. Formulas → Name Manager is where Claude checks for named ranges that may control key inputs.

Claude then maps the template's flow by working out which tabs feed others, with Assumptions → IS → BS → CF as the skill's example. It notes any supporting schedules and how they link to the main statements, and it documents the template's specific line items and structure before populating anything.

Links between tabs come up again in Step 3, where the skill has Claude validate them in three ways. A value that appears on more than one tab should be linked and not duplicated. Schedule totals should tie to the corresponding line items on the main statements. Period labels should align across all tabs.